**We're a tiny team, so I need to know how long things take. When the marketing plugin's `/seo-audit` finds topics we're missing, it estimates the effort too, right?**

Right. For every content gap it identifies, the `/seo-audit` skill in Anthropic's marketing plugin has Claude give an estimated effort on a three-step scale: quick win (1-2 hours), moderate (half day) or substantial (multi-day). Four other details accompany that estimate. You get the topic or keyword to target, and an explanation of why it matters in terms of search demand, competitor coverage and funnel stage. There is also a recommended format, such as a blog post, landing page, guide or comparison page, and a priority of high, medium or low.